A data analyst building a report from Linear can't remember what an issue record actually contains, and his guessed field names keep failing. He can ask the API itself. Linear's GraphQL API supports schema introspection, meaning queries that describe the schema, and the `linear-api` skill reference in Anthropic's claude-tag-plugins repository gives this query for discovering any type's fields:

```graphql
{ __type(name: "Issue") { fields { name type { name kind ofType { name } } } } }
```

The result lists each field of `Issue` by `name`, along with its type's `name`, `kind` and `ofType`. Swapping `"Issue"` for another type name, such as `"Project"`, shows that type's fields. Like every Linear GraphQL call, it goes by `POST` to `https://api.linear.app/graphql`.